Checkmarx Fusion SAST (static application security testing) handles detection in the Checkmarx application security platform. It combines two methods: deterministic scanning and Claude's reasoning. Checkmarx's listing on the Claude Marketplace says the combination serves "to discover the most comprehensive set of vulnerabilities that are exploitable." That description of its coverage is the listing's own claim.